**How many times does Claude Tag auto-retry? Does it keep going until it works?**

It doesn't retry indefinitely. When a Claude Tag message in a Slack thread says Claude will retry automatically, as after repeated API server errors, the same conversation wakes again on its own up to three times. The wait that Claude names grows with each retry, so a later message can quote a longer delay than an earlier one.

A newer message from you in that thread cancels the pending retry. If all the retries run out, Claude says it stopped after retrying and asks you to mention it in order to continue.